**Troubleshooting Claude Tag setup**

These entries cover problems while setting up Claude Tag, the Team and Enterprise plan feature that puts Claude in Slack channels.

**There is no Start setup button.**
At `claude.ai/admin-settings/claude-tag`, an account that can run setup sees **Start setup**, or **Resume setup** when setup was begun earlier. **View setup guide** and **Go to chat** in their place mean the signed-in account can't run setup, which requires the Owner role in that organization.

**Slack says Claude isn't in the channel.**
`@Claude connect`, the command that requests a pairing code, was sent before Claude was invited. The notice includes an **Add Them** button. After clicking it, send `@Claude connect` a second time.

**The reply names someone to ask and contains no code.**
The sender isn't a Slack workspace admin or Grid org admin, and only those roles can run the command. An admin should run `/invite @Claude` in any channel and then post `@Claude connect` as a new message without extra text.

**A colleague can't see the code in the channel.**
Claude's reply is shown only to the person who sent the command, so that person has to pass the code along.

**The workspace is paired, but mentions return "Claude isn't on in this channel yet."**
Pairing covers the entire workspace, yet Claude answers mentions only after the Launch Claude Tag step is finished. After launch, Claude can be tagged in any channel it has joined, except where Claude Tag has been limited to specific channels.

**Selections on the launch step disappeared.**
Launch step choices are saved only when **Launch Claude Tag** is clicked. The pairing isn't lost: **Resume setup** continues from the next step after it.